Switching to a different Claude model will not clear a 400 error caused by a removed request parameter. Consider an application that calls several models through the Messages API and sends `top_p` to only one of them. Once its requests use API version `2026-10-21`, those calls fail, and redirecting them to another model fails the same way, because the removal covered every model. The parameters that version took away were `temperature`, `top_p`, and `top_k`.